`turn.start`, `prompt.submit`, `prompt.fill`, and `turn.complete` stubs in a Claude Code mod test return each event's own result, with no `value` wrapper. A stub is a hook registered with `on` that answers for Claude Code. The last line below shows how a test fires `turn.complete`, with `'...'` marking text to fill in.

```typescript
on('turn.start', ($, e) => ({ turnId: e.turnId }))
on('prompt.submit', ($, e) => ({ text: e.text }))
on('prompt.fill', () => ({ isFilled: true }))
on('turn.complete', () => ({ text: '' }))
await $.turn.complete({ turnId: '...', reason: 'answer', answer: '...', durationMs: 0, isAborted: false })
```